A backend developer already has a working Zoom integration with a token that her other calls accept. She reuses that token for a new file-transcription call, the call fails, and she cannot see why.

One thing to check is the kind of credential. The Scribe Transcription Pipeline use case in the partner-built Zoom plugin for Claude (anthropics/knowledge-work-plugins) lists, among its common failure points, "wrong credential type (Build JWT vs normal OAuth token)". Its minimal flow for Zoom AI Services Scribe includes a step that generates a Build JWT, placed right after the input file or storage prefix is identified and before fast mode or batch mode is chosen. If her reused token is a normal OAuth token, she has skipped that step. Following the flow, she generates a Build JWT and then submits the Scribe request.